The systems technician who looks after the nightly file drop finds that it failed. He wonders whether the morning report crashed, or worse, showed the previous day's numbers as new.

The morning-plant-pulse skill in Anthropic's Claude for Manufacturing plugin rules out both. When last night's export did not land, it tells Claude to run anyway, report the gap prominently, and never silently reuse yesterday's data. The record for that production day is stored as:

```
data_complete: false
```

The dashboard's trend then shows a gap for that day, never a zero. If the failure is partial and only one line's export is missing, the run reports on what is there and names what is missing. The skill treats a missing export as a finding, since silence, stale data and a crash all look alike to a supervisor at 6am.